`BetaWorkspaceRateLimit` is the object returned by Set Workspace Rate Limits, a beta organization endpoint of the Claude API. It is the targeted rate-limit group's entry with the request applied, in the shape that `GET /v1/organizations/workspaces/{workspace_id}/rate_limits` returns. An example 200 response with placeholder values:

```json
{
  "group": {
    "id": "id",
    "display_name": "display_name",
    "type": "model_group"
  },
  "limits": [
    {
      "org_limit": 0,
      "source": {
        "type": "workspace"
      },
      "type": "type",
      "value": 0
    }
  ],
  "models": [
    "string"
  ],
  "rate_limit_id": "rate_limit_id",
  "type": "workspace_rate_limit",
  "workspace_id": "workspace_id"
}
```